Testing new homepage messaging without first pulling in designers or engineers is one use of Claude Cowork that Anthropic documents. The inputs are the current homepage, a new direction, and a custom skill holding the team's voice, positioning intent and page-structure conventions. From these, Claude visits the live page, picks out its core modules and produces an HTML mockup, regenerating it as a human reviewer supplies directional edits. The team behind this workflow, per "Deploying Claude across your organization," is product marketing at Zapier.